**Blast Radius: listing pending migrations**

Blast Radius, a Claude Code mod that pauses risky shell commands, lists pending migrations by running the migration tool's own status command. One example is:

```bash
python3 manage.py showmigrations
```

Running that status command loads the project's code before the user has chosen Proceed or Cancel. If the command fails, the pane says it couldn't list the migrations.